**Questions and answers: auditing Cowork sessions started on web or mobile**

*What did Anthropic change?* As of an announcement dated August 3, 2026, the Compliance API covers Cowork sessions that start on claude.ai web or mobile. Transcripts of those sessions can be retrieved, which lets a compliance team bring them into its audit process.

*Which organizations can use it?* Anthropic names Claude Enterprise organizations as the ones that can retrieve the transcripts.

*What was the release stage?* The feature was announced in beta.

*Is a new credential needed?* Anthropic says that the Compliance Access Key an organization already holds works for these transcripts. The relevant scope is `read:compliance_user_data`.

*How does a team see which sessions are available?* It sends a request to the listing endpoint, `GET /v1/compliance/apps/sessions/remote`, which lists the Cowork sessions started on claude.ai web or mobile.

*How does a team read a session?* A second endpoint, `GET /v1/compliance/apps/sessions/remote/{session_id}/messages`, returns the transcript of one session, where `{session_id}` stands for the session being requested.

*Which starting surfaces does the announcement name?* It names two, web and mobile, and it describes the covered sessions by where they start: on claude.ai web or on mobile.